Someone documenting an API should supply an endpoint reference with request/response examples, describe authentication and error codes, cover rate limits and pagination, and provide SDK examples. Those four items make up the outline for API documentation, one of five document types handled by the `documentation` skill in Anthropic's Engineering plugin.